**Can I blindly resend a refused Claude API request to whatever `recommended_model` says? And why don't I ever see the credit token fields?**

Not blindly. `recommended_model` sits in a refusal's `stop_details`, and it's a hint: your request might not be valid for the model that it names, so be ready for that retry not to work. The field also shows up only when the request set `fallbacks`, so code that reads it must handle its absence.

The credit fields depend on something else. `fallback_credit_token` and `fallback_has_prefill_claim` are included in `stop_details` when you use one of the fallback credit betas. If you haven't turned on one of those betas, that explains why your Claude Messages API refusals lack them.